When output speed matters more than price, Claude Opus 4.6 can generate output tokens up to 2.5x as fast in exchange for premium pricing. The control for this on the Claude API is the `speed` parameter. Anthropic released the option in research preview on February 7, 2026, initially gated by a waitlist, and named it fast mode.